**`SKILLS` and `MCP_SERVERS`**

`SKILLS` and `MCP_SERVERS` are two settings in `config.py` of the Claude in Office Python bootstrap reference server, part of Anthropic's anthropics/financial-services repository. Together they hold the full catalog of what the server can hand out to employees: skills in the first, MCP servers in the second. An administrator edits both when customizing the server for their own organization.